Freelance developer Arjun built a page for commenting on changed code, but clicking several lines leaves several input boxes open at once. He also needs a way to track which remark belongs to which line.

The comment system in the playground skill's diff review template (playground plugin, GitHub repository anthropics/claude-plugins-official) handles both problems. Each diff line gets a unique identifier, and a `comments` object maps that lineId to the comment text. The `selectLine` function first deselects the previously selected line and closes the active comment box. It then selects the new line and activates that line's box:

```javascript
const comments = {}; // { lineId: commentText }

function selectLine(lineId, lineEl) {
  // Deselect previous
  document.querySelectorAll('.diff-line.selected').forEach(el =>
    el.classList.remove('selected'));
  document.querySelectorAll('.comment-box.active').forEach(el =>
    el.classList.remove('active'));

  // Select new
  lineEl.classList.add('selected');
  document.getElementById(`comment-box-${lineId}`).classList.add('active');
}
```

Because the clearing happens first, a click leaves Arjun with one selected line and one active comment box.